Getting the local user object in the Zoom Video SDK for Windows depends on being in a session first. `getMyself()` is called on the `IZoomVideoSDKSession`, and a request for the session made ahead of the join yields `nullptr`, as the wrong example below shows. The point at which both become available, according to the Zoom plugin's guide in Anthropic's knowledge-work-plugins repository, is the `onSessionJoin` callback.

```cpp
// WRONG - not in session yet
IZoomVideoSDKSession* session = sdk->getSessionInfo();  // nullptr!
sdk->joinSession(context);
```